**I always read 401 and 403 as "bad key, make a new one." Is that good enough for the Compliance API's Security posture endpoint?**

They point to different fixes. A 401 `authentication_error` is about the key itself: it is missing, not recognized, or neither a Compliance Access Key nor an Admin API key. Send a valid Compliance Access Key in the `x-api-key` header.

With a 403 `permission_error`, the key may not call this endpoint, usually because it lacks both `read:compliance_org_data` and `read:org_audit`. Use a key that holds either scope. A replacement key with the same scopes would change nothing there. Watch for `read:compliance_user_data` in particular: a key that holds only that scope also gets a 403.